# Design note: modeling SpendLimit and SpendSummary separately

A dashboard built on the Claude Enterprise Admin API (public beta, for organizations on Enterprise plans with usage credits enabled) meets two objects that both contain `scope`, `amount`, `currency` and `period`. They serve different purposes and deserve separate types.

**SpendLimit is configuration.** It is a limit set at one scope level, where a scope is a level of the hierarchy such as a user, seat tier, group or the organization. It has `type` (always `"spend_limit"`), an `id` prefixed `spl_`, and RFC 3339 `created_at` and `updated_at` timestamps. Its `amount` is a string in minor units, or `null` for unlimited. `currency` is the organization's ISO 4217 billing currency, and `period` is the recurring enforcement window, such as `"monthly"`.

**SpendSummary is a computed report row.** It describes one member, so its `scope` has type `"user"`. It has no `id` and is not an addressable resource. Its `amount` is the effective limit in minor units: `null` is unlimited and `"0"` means usage credits are disabled. It adds `period_to_date_spend`, the usage credits accrued since the current period started, along with two fields that link it to configuration.

**The link between them.** `source` is the scope from which the member's `amount` was resolved, and `spend_limit_id` identifies the SpendLimit at that scope. A key with `read:spend_limits` can fetch it through `GET /v1/organizations/spend_limits/{spend_limit_id}`.

**Decisions for the dashboard:**

- Key stored SpendLimit records by `id`.
- Key SpendSummary rows by `scope.user_id`, since they have no identifier of their own.
- Label a member as overridden when `source` equals `scope`, which is the case for a per-user override, and as inheriting otherwise.